**Q: What changed about plan availability for Claude's Integrations, Research and web search in June 2025?**

In an update dated June 3, 2025, Anthropic expanded availability of all three. Integrations, which connect apps and tools to Claude, and Research, Claude's capability for investigating a request and producing a report, became available on the Pro, Max, Ultra, Team and Enterprise plans. Web search became available globally on all Claude plans. For comparison, at the May 1, 2025 launch, Integrations and advanced Research were in beta on Max, Team and Enterprise, and web search was globally available on Claude.ai paid plans.